# Worked Example: A Quarterly Review of a Claude Cowork Program

Priya administers Claude Cowork, the Claude product for delegating multi-step work, at a company that has moved from pilot to scaling. She is preparing a quarterly business review, her regular cadence for keeping stakeholders informed.

**Impact.** Her program tracks three questions: are people using Cowork, how deeply, and is it paying off? At the scaling stage the emphasis moves to the third. Priya leads with outcomes that matter to leadership and pairs her numbers with short case studies written by team leads.

**Spend.** She confirms the group-based spend limits. Some users belong to several groups, so she also checks the org-wide setting that decides which limit applies across a user's groups. She notes for the finance lead that an org-level cap overrides individual seat limits.

**Governance outside the product.** Some governance needs manual processes, and Priya reports on three of them:

- The allowlist of approved connectors is current, and new requests went through standard change management.
- Champions, the enthusiastic adopters who support each department, drove the quarterly curation review. It archived stale skills and promoted high-value workflows to official plugins.
- Data policies and audit cadences were reviewed as the user base expanded, which is due at each stage of rollout.

**Support.** Champions were active daily in the dedicated Cowork channel during the first month, and weekly office hours continue. Monthly user groups let teams present useful skills or plugins to the wider organization. The IT helpdesk routes Cowork issues separately from general claude.ai support, which is the preferred arrangement where possible. Escalation paths tell users where to report breakages and where to request access or more usage.